**Controlling what Claude Code can write**

To limit what an agent can write, the tool to use is filesystem controls. Claude Code's approval step for `rm` and `rmdir` doesn't serve that purpose. That step asks for approval, in the `default` permission mode, when a command is recognized as removing the working directory or another critical path, and the sandbox's auto-allow mode lets some inline-script removals skip it. The critical-path removal check works as a permission gate and doesn't sandbox the agent.